**Request higher limits** is the button that Claude Platform on AWS organizations use, on the Rate limits page of the Claude Console, to ask for higher rate limits or a higher spend cap. Using it takes permissions of two kinds: the Admin role in the Claude Console, and the IAM actions `ListAccountRateLimitIncreaseRequests` and `CreateAccountRateLimitIncreaseRequest`.